**Where in a failed response is the actual reason?** *First week with Claude Managed Agents. My dashboard groups failures by `type` and everything lands in one bucket.*

You are grouping on the outer field. Managed Agents (beta) returns errors in the standard Anthropic API format, where `type` appears at two levels:

```json
{
  "type": "error",
  "error": {
    "type": "invalid_request_error",
    "message": "Description of what went wrong"
  },
  "request_id": "req_011CRv1W3XQ8XpFikNYG7RnE"
}
```

The top-level `type` is just `"error"`. Group on the nested `error.type`, which names the kind of failure, such as `invalid_request_error`, `not_found_error` or `rate_limit_error`. Its sibling `error.message` describes what went wrong and is useful to display in a detail view. The response also carries an HTTP status code.